A new hire at a logistics firm needs to know how the company handles a damaged shipment. He suspects the procedure is written down somewhere among hundreds of team pages and tables, but he has no idea where to look, and a generic answer from an assistant would not reflect how his company actually does it.

If the firm keeps its knowledge in Notion, the Notion connector from the Claude marketplace fits this need. Its listing describes a feature called "Find answers in your workspace": the connector searches the workspace's pages and databases so that answers are grounded in the team's knowledge. With the connector added, he can ask Claude his question, and the search draws on what his colleagues have already written in Notion. The listing's tools include notion-search and notion-fetch.